An engineer reviews fixes for execution problems at an investment firm, because the agents investigating those problems propose their fixes as pull requests. The same agents hold read-only access and remain outside the latency-critical path. Together these limits make up the control "Agents stay out of production paths," one of the controls that Anthropic describes in its guide "The AI investment firm."